The setup page is asking Bogdan, who runs IT for a chain of bike shops, for a code that he doesn't have. The Claude app is already installed in Slack, and he has searched his email for the code without luck.

Claude Tag (Claude working in Slack channels, on Team and Enterprise plans) issues its pairing code inside Slack. The code links the workspace to a Claude organization. In any channel, Bogdan first adds Claude:

```text
/invite @Claude
```

He then sends a new message containing nothing else:

```text
@Claude connect
```

Claude answers in the channel with the pairing code, in a message that only the sender can see. The command is limited to Slack workspace admins and, on Enterprise Grid, Grid org admins. Anyone else who sends it gets a message naming who to ask.